**A finished scan is not always a green light**

A pipeline that promotes a Claude Enterprise plugin version as soon as its scan finishes can still be refused. With content scanning on, `completed` clears the way only alongside `pass` or `warn`. Paired with `fail` or `unknown`, the Plugins API returns `400 scan_failed`, as it does for `errored` with any `reason` but `scan_unavailable`. Promoting too early, during `processing`, returns `409 scan_pending`. A version that was never scanned is allowed. Read the version's `content_scan` before sending the request.